# Questions about managing your skills list in the Claude apps

A skill is a set of instructions, scripts, and resources that Claude loads for a specific task. These answers apply to claude.ai and the Claude desktop app.

**Why do I have access to skills that I didn't write?**
Skills come from several sources. Besides the custom skills you create, there are Anthropic skills, partner skills, and organization-provisioned skills, which an Owner deploys on a Team or Enterprise plan.

**I added a skill from the directory and no longer use it. Is removing it permanent?**
No. A skill added from the directory comes off your list when you remove it, and you can add it again later.

**How do I stop Claude from using my own skill without deleting it?**
On the **Plugins** page, open the skill's menu. While a skill you created or uploaded is on, the menu offers **Disable** and **Delete**. Choose **Disable** to turn the skill off. **Delete** deletes it, and people you shared it with lose it too.

**A teammate shared a skill with me, and its menu on the Plugins page has no Remove. Why?**
While a directly shared skill is on, **Disable** takes the place of **Remove** in its menu on that page.

**Will my custom skills follow me into my company's Claude organization?**
They won't. Migrating a personal account to a Team or Enterprise organization leaves custom skills behind, so download the ones you want to keep before you migrate.